A developer-relations intern is drafting an FAQ for iPhone developers who embed video calls, and he wants to know which questions people tend to ask. The Zoom plugin, a partner-built Claude plugin in Anthropic's knowledge-work-plugins repository, answers this in its "Meeting SDK (iOS) Pointers" page, part of the meeting-sdk skill. Under the heading "Common Forum Questions" it lists three:

- "How do I initialize the iOS Meeting SDK?"
- "What permissions/entitlements do I need for camera/mic?"
- "How do I customize UI vs default UI?"

The three cover setting up the Zoom Meeting SDK on iOS, getting access to the camera and microphone, and choosing between a customized interface and the default one. The intern uses them as the three headings of his draft.